**`claude-opus-5-6` in an agent definition, whichever provider serves it**

`claude-opus-5-6` is a Claude API model ID, the form in which agents on a self-hosted Claude Managed Agents server name their models. The server translates the ID for the inference provider in use, so the agent definition works unchanged under any provider that serves that model. Two cautions apply. A model newer than your server's release might need to be added to the server's settings. Some tools and agent settings also depend on the provider, so check feature support by inference provider before you choose one.